Autonomous contract management is a Spellbook offering that Anthropic's case study described as recently launched. It moves agreements through an organization, beginning at the moment a salesperson requests one. From there it carries the agreement through triage, review, and negotiation, and on to storage and long-term monitoring. Spellbook is a legal AI company whose contract agents are powered by Claude.